Nine tools for Orion Connect and ten for Redtail add up to 19 in total. A tool's prefix shows which system it belongs to: names that begin with `orion_connect_` go with Orion's portfolio accounting solution, and names that begin with `redtail_` go with Orion's CRM. This is the tool set listed for the Orion plugin in the Claude marketplace.